**I assumed the sample queries in a text-to-SQL prompt for Claude should all look alike so the model learns one pattern. Is that how Anthropic's cookbook does it?**

No. The three few-shot examples (sample questions paired with their SQL) in the Claude Cookbook guide "Text to SQL with Claude" (September 23, 2024) each show a different SQL pattern. Listing the HR employees uses a JOIN with a WHERE filter. The average Engineering salary is an aggregate over a join. Finding the oldest employee uses sorting with a limit.

```sql
SELECT e.name FROM employees e JOIN departments d ON e.department_id = d.id WHERE d.name = 'HR';
SELECT AVG(e.salary) FROM employees e JOIN departments d ON e.department_id = d.id WHERE d.name = 'Engineering';
SELECT name, age FROM employees ORDER BY age DESC LIMIT 1;
```

The guide's Python code sends the prompt that holds them to `claude-sonnet-5-5` and runs the generated SQL against a test SQLite database with `employees` and `departments` tables.